**Q: Renaming or removing something in the anthropic-sdk-rust public API. What's the procedure?**

The CLAUDE.md of Anthropic's anthropic-sdk-rust repository says a rename or removal keeps the old name as a deprecated alias, and every deprecation names its replacement. Something that was never released gets no alias; you simply rename it.

Retiring an option before a breaking release (a major version, or a minor one below 1.0) has three steps: keep the option working, mark it deprecated the way the language does, and remove it at the next breaking release. Until then, passing the option should fail only if the old behavior can't be honored at all.